**Message threads: platform list and unchanged pricing**

Message threads reduce each later turn of a conversation to the new messages plus the previous response `id`. The feature is in beta (header `message-threads-2026-08-12`) and is available on the Claude API, Claude Platform on AWS, Claude Models on Google Cloud (Anthropic managed), and Claude in Microsoft Foundry. Threads do not change pricing, and they do not change rate limits.